# Decision guide: does Claude in Chrome fit your call-logging need?

Claude in Chrome is a browser extension that can read Google Calendar, match meeting attendees to Salesforce contacts and draft activity logs for review. The questions below show whether it suits a given situation.

**Are you on a paid plan?** Claude in Chrome is available to all paid plan users. Getting started means installing the extension.

**Do you want to avoid an integration project?** Claude in Chrome operates the calendar and the CRM through browser use, which means that it works in the browser sessions where you're already signed in. There's no API configuration, no integration to set up and no IT ticket. Being logged into Google Calendar and Salesforce in Chrome is what lets Claude work in both.

**Is it one day of calls or a backlog?** Either works. For a single day, ask Claude to log today's external meetings. If you've fallen behind, ask it to handle several days at once, such as every external meeting from the past week ahead of a pipeline review.

**Did a call change the deal itself?** Activity logs aren't the only records in reach. While logging, you can ask Claude to update an opportunity record based on what you learned. Examples include:

- moving the stage to "Demo Scheduled"
- changing the close date to the end of Q1
- adding a competitor to the competitors field

**Can you supply the substance of each call?** Claude handles the cross-referencing and formatting, but it depends on you for notes about what was discussed. Plan to give a quick summary per call and to review the drafts before Claude creates the records.